`<linear_issue_description>` is one of the tags that `src/agent.ts` wraps around issue text in the Linear × Claude Managed Agents bridge quickstart. The prompt consists of the issue title, description and comments, and anyone with access to the Linear workspace can write those, so they are untrusted input. Each piece gets its own tag, and the agent's system prompt says to treat tagged text as data. According to the quickstart's skill.md, this lowers the odds that an injected instruction is followed but does not remove them.